**Keeping provider keys off developer machines**

Developers can use Claude Code against a company's model provider without being handed an API key or cloud credential. Each person signs in with the corporate identity provider via SSO and receives a short-lived bearer token, while the real upstream key or credential stays solely inside the organization's infrastructure. The self-hosted service that keeps the credential and stands between client and provider in this arrangement is Claude apps gateway.